The platform team behind a translation service wants to see when Anthropic staff access its data. An engineer switched on the relevant option, wrote a script that polls for records every minute, and is puzzled about how soon anything should show up.

Access Transparency is the feature involved. It is a record, available through the Compliance API, of access to your data by Anthropic personnel, for everything that Access Transparency covers. Two delays matter for the script. Recording starts within 2 hours after Access Transparency turns on. Each event then arrives in the Activity Feed within 2 business days of the access it records, so the feed is not a live view.

One limit applies if the team uses Enterprise Frontier Safeguards (EFS, in beta), which stores data in a bucket the customer owns: on Claude Platform, Access Transparency has no record for data in customer-owned storage.